**We lose track of which renewals are shaky until it's too late. Can Claude help me check the whole quarter at once?**

Yes. In Claude Cowork you can run a renewal risk audit, which goes through every account renewing this quarter and scores it on three things: product usage, customer sentiment, and open executive commitments. Claude Academy files it under Sales and estimates 15 minutes. The setup is to connect tools such as Salesforce and Gong, put your renewal files in a working folder, and give Cowork a prompt asking for a red/yellow/green score on each account. You can then have the result published as an artifact, a single link that leadership opens.